Dialing reasoning up or down the OpenAI way produces no change after a project is repointed at the Claude API. Through Anthropic's OpenAI SDK compatibility layer, thinking is either already on (Claude Mythos Preview, and Claude 5 and later models) or turned on with a `thinking` object of type `enabled` on the remaining models, such as Claude Sonnet 4.6. Asking for `{"type": "adaptive"}` is refused with a 400 error. The OpenAI field that gets disregarded in all of these cases is `reasoning_effort`.